One minute is the smallest unit of timing that a scheduled deployment in Claude Managed Agents (beta) can express, so schedules cannot be defined in seconds. To say "Fridays at 8 PM in New York", you give the cron string `0 20 * * 5` as `expression` and `America/New_York` as `timezone` (capitalized `Expression` and `Timezone` in C# and Go). Both go with `"type": "cron"` in the deployment's `schedule` object.